The Archive a Memory Store endpoint on Amazon Bedrock, `POST /anthropic/v1/memory_stores/{memory_store_id}/archive`, handles a repeated request by leaving things as they are. When the Claude Managed Agents memory store named in the path is already archived, this beta endpoint returns that store unchanged. The first archive call is the one with an effect, and that effect can't be undone.